**Conversation-level budgets for the advisor tool**

The advisor tool (`advisor_20260301`, beta on the Claude Messages API) lets an executor model consult an advisor model, and a budget covering a whole conversation is enforced in your own code. Count advisor calls client-side. When the count reaches your cap, remove the advisor tool from `tools`. Earlier `advisor_tool_result` blocks do not need to be stripped from the message history. If you send earlier thinking blocks back, removal can return a 400 error unless `prefix_mismatch_behavior` is `"drop_block"`.